**What's actually running under the hood when the debate tool Claude made argues back at me?**

The debate practice artifact uses Claude's API. An artifact is an interactive tool that Claude builds, and this one relies on the API for three jobs: generating counterarguments in real time, evaluating the responses you give, and adapting the difficulty based on how you perform. The challenge therefore shifts with your results during the session. You are asked for permission the first time the artifact uses Claude, and allowing that request lets it use Claude's reasoning inside the tool.